The `/build-dashboard` skill in Anthropic's Data Analyst plugin (`data`) begins by having Claude determine five requirements before anything is built. The purpose may be an executive overview, operational monitoring, deep-dive analysis or team reporting. The audience is whoever will use the dashboard. Key metrics are the numbers that matter most. Dimensions are what users should be able to filter or slice by. The data source may be a live query, pasted data, a CSV file or sample data.